Amara teaches at a school on a Claude Team plan and created a plugin for building grading rubrics. Three colleagues in her department asked for it at lunch, and she isn't sure where to click to hand it over.

The control she needs is **Share**, which works on Claude Team and Enterprise plans for a plugin she created or uploaded. The steps are:

1. Open the plugin from her plugins list at claude.ai/customize/plugins/yours, in claude.ai or the desktop app.
2. Select **Share** at the top of the plugin's page. The plugin's menu in the list has the same **Share** item.
3. Add each colleague by name or email address.
4. Confirm the share.

Each person she names then gets the plugin in their own list of plugins. The share reaches members of her school's organization.